**Removing a call only when its result arrives is enough, surely?**

*That's my rule for pending calls in Claude Managed Agents (beta), and subagents shouldn't be special. Python.*

Subagent calls break that rule. When the server closes one, the session stream can show nothing but the status of the subagent's thread. Anthropic's reference custom tool loop (Python 3.11+, `anthropic` 2.19.0+) therefore watches two thread events:

```python
case "session.thread_status_idle":
    if event.stop_reason.type != "requires_action":
        drop_thread(event.session_thread_id)
case "session.thread_status_terminated":
    drop_thread(event.session_thread_id)
```

The helper deletes each pending call that belongs to that thread:

```python
def drop_thread(thread_id: str) -> None:
    for call in list(calls.values()):
        if call.session_thread_id == thread_id:
            del calls[call.id]
```

A terminated thread always loses its calls. An idle thread loses them too, except when its stop reason is `requires_action`, in which case they stay pending.